Porting a file download from one Claude SDK to another changes the spelling of the call while the job stays the same: retrieving a file that the code execution tool created in the Files API. A PHP service uses arrows and writes `$client->files->download()`. Java and Rust put parentheses after `files`, which gives `client.files().download()`. In C# and Go both names are capitalized, so the call reads `client.Files.Download()`.